**Q: Binary size matters for our Go service, which calls Claude through Vertex. Has Anthropic done anything to slim down the SDK?**

Two December 2026 releases of the Anthropic Go SDK addressed this. Version 2.23.0 (2026-12-16) included a client performance improvement that cut the SDK's binary size overhead by 59% in basic programs. That figure describes the overhead the SDK adds, measured in basic programs, and it is not a reduction of a whole application's size.

For Vertex specifically, version 2.25.0 (2026-12-18) added `vertex.NewClient`, which was introduced for smaller binaries. Since your service uses Vertex, move to 2.25.0 or later, which comes after both changes, and build the client with `vertex.NewClient`.